A finance manager at a chain of garden centers sees sales dip for two weeks. Her internal reports confirm the drop, but nothing in them explains it, and she suspects the cause lies outside the company.

Orion by Gravity, a plugin in the Claude marketplace described as an autonomous AI analyst, is pitched at this kind of blind spot. Its listing starts from a premise: "Your data is only telling half the story." It then states the remedy: "Orion connects your business metrics with external data sources." By that account, her company's own figures are one half of the picture, and Orion links them with data from outside the business. These are the listing's claims, and she can add the plugin to Claude from claude.com/marketplace/plugins/orion to judge them against her own numbers.